# Reference card: structured outputs coverage and the Java validation switch

**Feature.** Claude structured outputs: JSON responses shaped by a JSON schema.

**Platforms, all at stable status.** Microsoft Foundry; Claude Models on Google Cloud (Google managed and Anthropic managed); Claude Platform on AWS; Amazon Bedrock and Amazon Bedrock (bedrock-runtime); the Claude API.

**Supported models.**

| Version line | Model IDs |
|---|---|
| 5.6 | `claude-opus-5-6`, `claude-sonnet-5-6` |
| 5.5 | `claude-opus-5-5`, `claude-sonnet-5-5`, `claude-haiku-5-5` |
| 5.2 | `claude-fable-5-2`, `claude-mythos-5-2` |
| 5.1 | `claude-fable-5-1`, `claude-mythos-5-1` |
| 5 | `claude-fable-5`, `claude-mythos-5`, `claude-opus-5`, `claude-sonnet-5` |
| Preview | `claude-mythos-preview` |
| 4.x | `claude-opus-4-8`, `claude-opus-4-7`, `claude-opus-4-6`, `claude-sonnet-4-6`, `claude-opus-4-5-20251101`, `claude-haiku-4-5-20251001` |

**Java SDK: local validation.** The Java SDK checks a schema on your side before any request, and the API checks it again remotely. The two can disagree when the SDK version is outdated, in which case the local check might refuse a schema the API accepts. For such compatibility issues, import `com.anthropic.core.JsonSchemaLocalValidation` and hand `JsonSchemaLocalValidation.NO` to `outputConfig` as the second argument.

**Request shape for `claude-opus-5-6` with the switch applied.**

```java
static class BookList {
    public List<String> books;
}

StructuredMessageCreateParams<BookList> createParams = MessageCreateParams.builder()
    .model(Model.CLAUDE_OPUS_5_6)
    .maxTokens(2048)
    .outputConfig(BookList.class, JsonSchemaLocalValidation.NO)
    .addUserMessage("Name a few well-known detective novels.")
    .build();
```

`BookList` is a static class whose public `books` field describes the expected JSON, and it appears both as the type parameter and as the first argument to `outputConfig`.